**Close packet file names and save location**

Close packet files, the xlsx workbook and PDF summary produced by the month-end-prep skill in Anthropic's small-business plugin, carry an ISO 8601 year-month (`YYYY-MM`) in their names. For March 2024 the pair looks like this:

```
close-packet-2024-03.xlsx
close-packet-2024-03-summary.pdf
```

By default both are saved to the Desktop. When the user specifies a preferred path, that path is used instead.